**Which request should turn off parallel tool calls?**

Consider two Claude API requests. The first comes back with several `tool_use` blocks (Claude's tool calls), and the second sends the results. A developer who wants to avoid parallel calls adds the setting only to the second request and sees no change in those calls, because they had already happened. The right place is the first request, the one whose response contains `tool_use`. That is where `disable_parallel_tool_use` belongs.